Hannah, who looks after software for an advisory firm, is writing a one-page guide for new staff. She wants to state how many actions the Claude link to their client platform offers and whether any of them concern the firm's own people.

The platform is Nevis, and the link is the Nevis MCP connector, which lets users with an active Nevis account work with Nevis from Claude. Its Claude marketplace listing shows 21 tools, and every name begins with the prefix `nevis_`. They fall into five groups: five tools for clients, five for notes, five for tasks, four for comments and two for users.

The two user tools answer Hannah's second question:

```
nevis_get_current_user
nevis_list_users
```

Her guide can give the total of 21 and name these two as the only user tools listed.